**Does the Claude Managed Agents SDK have a method for validating an MCP OAuth credential? I'd like the Go name too, please.**

Yes. It is `client.beta.vaults.credentials.mcp_oauth_validate` in Python and TypeScript, and `client.Beta.Vaults.Credentials.McpOauthValidate` in Go.

As the path shows, credentials are nested under vaults rather than being a top-level resource. The other beta methods on `vaults.credentials` are `create`, `retrieve`, `update`, `list`, `delete` and `archive`. Go names them `New`, `Get`, `Update`, `List`, `Delete` and `Archive` on `Vaults.Credentials`. A credential can therefore be either deleted or archived, the same pair of options that vaults themselves have. The SDK sends the `managed-agents-2026-04-01` beta header on vault calls automatically.